Screening a payer's own 837 or encounter feed with Anthropic's Claude for Healthcare fraud-detection skill requires reshaping that feed first. The data ends up in `~/.claude/data/healthcare/fraud-detection/data-cache/corpus.duckdb`, split across six tables named `claims`, `claim_lines`, `claim_dx`, `members`, `enrollment` and `inpatient_stays`. LOAD-CLAIMS.md is the guide for the loading process, and the table layout to match is specified in `claims-schema.sql`.